# Three questions that decide whether Claude can write to a repository from Slack

With Claude Tag, Claude's access to a GitHub repository depends on GitHub settings and on Claude Tag Bundles. A Bundle carries repository access to wherever it is attached in Slack. Its repositories can be read and replaced through the Claude Tag API, a beta available to Claude Enterprise organizations only.

**Does the GitHub App reach the repository?** Claude works through its GitHub App, installed in a connected GitHub organization, and that installation sets which repositories the App reaches. Any repository added to a Bundle must be in such an organization and within the App's reach.

**What does the Bundle list?** Each Bundle has a write access list and a read-only list, and the two can't overlap. Writing includes reading, so a repository on the write access list needs no second entry. A typical split lets Claude write to an app's repository and only read the documentation repository. An entry may take the form `owner/*`: `acme-labs/*` spans every repository that the App reaches in `acme-labs`, now or later.

**What do other Bundles list?** A read-only entry limits what its own Bundle grants. Suppose `acme/docs` is read-only in one Bundle and on the write access list of a second. In any channel where the second Bundle grants that access, Claude can write to `acme/docs`.

To inspect a Bundle's lists by API, you need the Claude Tag API prerequisites, the Bundle's `capp_` ID, and an Enterprise Admin API key in `ANTHROPIC_API_KEY` with the `read:claude_tag` scope. Changing the lists takes `write:claude_tag`.